**Our tool list grows whenever an MCP server connects mid-chat. Problem for thinking on the Claude API?**

On models with preserved thinking, including Claude Mythos 5.1, Opus 5.5+ and Sonnet 5.5+, yes. The set of `tools` is part of what each thinking block's `signature` records, and the API requires a match when you replay the block. If `tools` is assembled from live state, such as connected MCP servers, plugins, permissions or a feature flag, request 2 can differ from request 1 and invalidate the blocks.

Look inside the definitions too. A description or schema rendered with dynamic content counts as a change: appending "Today is 2026-09-02." to a `lookup_order` description is enough. Reordering the array is harmless, since tools are compared as a set keyed by name.